The `max_retries` option adjusts the retry behavior built into the Anthropic SDKs. By default the SDKs retry Claude API 429 and 5xx errors on their own, with exponential backoff and `max_retries=2`. An application with different needs changes that value. One 429 is an exception to being retryable: when the usage tier's monthly spend cap has been reached, retries keep failing until access resumes.